**Onboarding conversation: a new operator asks about risk detection**

*A new operator and a senior colleague discuss risk detection in self-hosted Claude Managed Agents.*

**Where do I configure it?** In the console on our own server. That is where the feature gets turned on and where we pick the agents it reviews. We got access to self-hosted Claude Managed Agents by asking our Anthropic account team, which is the route for any team that wants it.

**Could I have turned it on myself?** Only with the `admin` role in the console. The server also has to be on a release that includes risk detection. A server on a release without it needs an upgrade first.

**The page says "Check running" and nothing else has happened. Is it stuck?** Give it time. The **Risk detection** page keeps that status until the check ends, and a check can take several minutes.

**What appears when it finishes?** A list with one row per risk and agent. High risk is sorted to the top, so start reading there.

**A row tells me that an agent has a risk. How do I see why?** Select the risk, then select a session. You get three things: the finding, the evidence, and a recommended fix.

**One of our agents was left out during setup. How do I add it?** On the **Risk detection** page, click **More actions** (⋯) and then **Select agents**. The same path lets you drop an agent from review, so the original selection is not permanent.